The `transcripts` array of a Safety Case lists its flagged messages. Each entry has an `item_id`, such as `msg_01XFDUDYJgAACzvnptvVoYEL`, and a `user_profile_id`. In Anthropic's Safety Cases API (beta, part of the Compliance API), `user_profile_id` is `null` when there's none or when the message is more than 28 days old. A Safety Case file, which Anthropic can write to a bucket in your own cloud account, leaves the key out when there's none.